Asset class names must never be invented or guessed when Claude prepares ERP rules for a Tres Finance organization; the exact verified names come from `transaction_profile.txt`. Claude also sorts tags and wallets by purpose, notes account UUIDs by type from `chart_of_accounts.txt`, reviews coverage, gaps and naming convention in `existing_rules.txt`, and works out which wallet holds which verified assets. All of this draws on every file in `data/<org_name>/` and is meant for Claude's own understanding, not for a long write-up. It forms Step 3 of the TRES Finance plugin's `tres-erp-rule-suggestions` skill.